**Q: If machines handle the alert queue at Doppel, what do the human analysts do all day?**

They move to work that needs human judgment. According to Anthropic's case study on Doppel, the social engineering defense company, automation frees analysts from moving alerts through queues. Instead they label the hard cases that become evals, the test sets used to grade Doppel's detection. They also run investigations and red-team exercises, in which they take the attacker's side to test defenses, and they write threat intelligence reports for Doppel's customers.